**Q: Next month our Claude Sonnet 5.5 desktop agent moves from Amazon Bedrock to Google Cloud. It uses the `computer_20251124` tool. Will it survive the move unchanged?**

No, it will start getting 400 errors. On Google Cloud, and equally on the Claude API, Claude Sonnet 5.5 accepts only the computer toolset, `computer_toolset_20260801`, for computer use. Your agent works today because Amazon Bedrock still accepts `computer_20251124` for that model. Claude Opus 5.5 has the same split: a 400 for `computer_20251124` on the Claude API and Google Cloud, acceptance on Bedrock. Before the move, replace the tool entry with this one, which needs no beta header:

```json
{"type": "computer_toolset_20260801"}
```

Update your loop too, since toolset calls name the action in the `tool_use` block's `name` instead of `input.action`.